The API's acceleration limits were the subject of a Claude Platform release note dated August 11, 2025. It warned that some customers might encounter 429 errors, of type `rate_limit_error`, after a sharp increase in their Claude API usage. The note also described the earlier behavior: similar scenarios had previously produced 529 errors of type `overloaded_error`.